**Decision guide: what an account change does to your Claude profile**

A Claude profile is the page linked to your public @username, where you share artifacts. Profiles and usernames are in beta on Ultra plans. You can create one only on Ultra, and not on the Free plan. If you already have a profile and change plans, you keep your username, and a public profile stays public. The differences lie in what you can still do.

**Moving from Ultra to Pro or Max.** You can remove artifacts from your profile page, but you can't add new ones or update those already there. Finish any additions or updates before you move.

**Downgrading to the Free plan.** The artifacts you added don't show on the profile, their public links may stop working, and adding or updating is unavailable. You can remove your name, bio, links, or collections, but you can't add or change them. You can also make the profile private, but making it public again requires a Pro, Max, or Ultra plan.

**Joining a Team or Enterprise organization.** The outcome depends on your choice. If you keep both accounts, nothing changes. If you choose to use only the organization, you keep your username and profile, but the artifacts come off the profile, their public links stop working, and you can't add them back. Keep both accounts if those links matter to you.

**Deleting your account.** The profile doesn't outlast the account. Deleting your Claude account also removes it.